"Checking the forecast" shows up in one part of a farm irrigation planner's responses, while a four-sentence explanation of which fields it will inspect next shows up in another. The planner runs on `claude-opus-5-6`, and its developer suspects a parsing bug.

The split is expected. Claude Opus 5.6, Claude Sonnet 5.6 and Claude Sonnet 5.5 sort the notes they write between tool calls by length. A note longer than a sentence or two becomes a progress update, which is a `thinking` block. A shorter remark remains an ordinary `text` block.

To show everything the agent says while working, the planner renders both kinds: `text` blocks, and `thinking` blocks that carry text. On Claude Opus 5.6, thinking `display: "updates"` with the beta header `thinking-display-updates-2026-08-18` fills those update blocks, which are empty under the default `"omitted"`.